**Our scientists can't keep up with the papers in their field. What would Claude actually do in a literature review pilot, and how risky is it?**

Anthropic's "Enterprise AI Transformation Guide for Life Sciences" describes Claude synthesizing findings across large bodies of literature, drawing on PubMed, bioRxiv and proprietary databases. The output is cited, structured insights tied to a specific research question. The guide says risk stays low because the work remains assistive and fully reviewable. It makes the case for this pilot by saying that scientific knowledge doubles every few years and that staying current across hundreds of papers by hand is impossible. Research synthesis and literature review is one of the guide's three recommended first projects.